**Editing one setting of a Claude Tag network rule**

To change only the hosts of a Bundle Domain (a Claude Tag Bundle's network rule), send only the hosts; the action, methods, path patterns and ports remain as they were.

```json
{"match": {"hosts": ["example.com"]}}
```

This works because neither `action` nor `match` is required and omitted fields go untouched, even within `match`. Changing `action` is the case that needs more, since `ports`, `methods`, and `path_patterns` must accompany it. The Claude API operation with this behavior is the beta endpoint Update Bundle Domain.